**The `advisorModel` setting**

`advisorModel` is a Claude Code setting that names the default model for the deprecated advisor tool, through which Claude consults a second, typically stronger model at key moments of a task. Placing it in the settings file configures the default without opening a session:

```json
{
  "advisorModel": "opus"
}
```

The default is persistent, and the advisor still requires a main model that supports it.